`accountKey` is the value that Schwab's tools return with each account, alongside a masked account number such as `****1234`. Every Schwab tool that takes an account takes this key as its input, and the masked number is not a valid input. The Schwab read rules in Anthropic's Claude for Financial Advisors plugin state that a key is good for the current conversation only. They also forbid Claude from ever returning a key in a field.